Chat with Binti AI is a feature of the child welfare platform Binti and is powered by Claude. It lets social workers query case information in natural language rather than searching through hundreds of pages of documents. Anthropic's customer case study says the feature cites its sources for every answer and includes feedback mechanisms for continuous improvement.